An operations lead evaluating Anthropic's Claude for Financial Advisors plugin asks which system wins when three of them report the same private fund.

The plugin's alts-brief skill answers that no alts platform outranks another among iCapital, Addepar and CAIS. The figure is settled field by field, in this order, and never by which platform gave it:

1. A field that only one platform returns comes from that platform.
2. Figures at different as-of dates are lag, and the latest-dated one is used, with each shown by platform and date.
3. Figures that agree at the same as-of date are written once and labeled with every platform that gave them.
4. Figures that disagree at the same as-of date are a genuine conflict, and the brief picks neither.

An as-of date is the date at which a figure is stated. Only the fourth case stops the brief for the advisor.